Every month a podcast network turns its episode transcripts into show notes, sending Claude Fable 5.1 about 20 million tokens and getting 2 million back. Nobody waits on the results, yet the script makes one ordinary call per episode, and the producer asks whether the bill can shrink.

At base rates, Claude Fable 5.1 (`claude-fable-5-1`) charges $10 per million input tokens and $50 per million output tokens. The month therefore costs $200 for input plus $100 for output, or $300.

Submitting the episodes through the Batch API takes 50% off, and the discount covers input and output alike. The effective rates become $5 and $25 per million tokens, which brings the same workload to $100 plus $50, or $150.